**An admin blocked the MCP connector, yet requests still succeed**

A delay of up to one hour can separate an admin's change from its effect, so connector requests may keep working for a while after the block. Claude's MCP connector, the beta feature for calling remote Model Context Protocol servers from the Messages API, is allowed by default. Organizations on the Claude API, Claude Platform on AWS, or Claude Models on Google Cloud (Anthropic managed), and no others, can block it. The control is on the Claude Console's Capabilities page and is labeled **Allow access to the MCP connector**.